A wedding-planning service has couples chat with an agent in March about venues and then go quiet until June. The developer worries that the earlier discussion will have expired, and is considering a weekly ping to keep it alive.

No ping is needed for the conversation. A session in Claude Managed Agents (beta) keeps its conversation history until you delete the session. When the couple returns, sending a `user.message` event to the stored session ID continues the session with the March exchange still in its history.

Files follow a different rule. The sandbox, which holds the agent's filesystem and installed packages, has its state preserved for only 30 days after the sandbox is created, and activity doesn't extend that. By June the conversation remains, while a seating chart saved only in the March sandbox is gone.